**Estimating the loss after a 30-hour S3 outage**

Thirty hours passed before a theater-seating assistant's Amazon S3 bucket accepted writes again. The developer drafting the postmortem needs to say whether data from the first hours could be gone.

For Enterprise Frontier Safeguards (EFS, in beta) on Amazon S3, the answer depends on the platform. Anthropic retries failed writes of Sealed Safety Data (encrypted prompts, responses, and model reasoning) only for a limited time and deletes what hasn't reached the bucket. On Claude Platform, that deletion comes about 72 hours after the request, so a 30-hour outage ends before that point. On any other platform, such as Claude Platform on AWS, deletion can happen as early as about a day after the request, so the oldest data might already be deleted. Nothing is sent to Anthropic-managed storage instead, which is why the account team should hear about failures promptly.